BioRender's MCP Server Documentation is the reference for two kinds of information about the BioRender integration with Claude. It gives more details on accessing the integration, and it holds the integration's technical details. The integration itself is the connector that lets Claude search BioRender's scientific template library, find a user's own and shared BioRender files, and draft new figures.